At a property management firm, a developer adds a maintenance ticket tool to claude.ai with an address ending in `/mcp`. The firm's web framework answers by pointing callers to `/mcp/`, and the tool doesn't work.

The tool is a Model Context Protocol (MCP) server behind an MCP tunnel in Claude Enterprise. The proxy's log shows `request completed` with status 308. Since the proxy returns the server's response unchanged, the redirect comes from the ticket server itself.

For a 301, 302, 307, or 308, the remedy is to put the final path in the connector URL, the address used to add the server as a connector. A trailing slash counts as part of that path. Here the developer corrects the connector URL so that it ends in `/mcp/`, the path the server redirects to.